`match.methods` is the list of HTTP methods that a Claude Tag domain entry matches. A domain entry is a rule in a Bundle that allows or blocks Claude's requests to named hosts. In an update through the Claude Tag API (beta, Claude Enterprise organizations only), every list that is sent replaces the stored list and isn't merged into it. A default allow entry holds `GET`, `HEAD`, and `OPTIONS`, so adding `POST` takes all four values, as in this Python argument:

```python
match={"methods": ["GET", "HEAD", "OPTIONS", "POST"]}
```